**`Confirmed by` in a floor layout**

`Confirmed by` is the header line of a claude-for-manufacturing floor layout that records the name or role the person typed, plus the date:

```
- **Confirmed by:** plant manager, 2026-11-10
```

According to the plugin's floor layout contract, when this value is absent the `daily-production-report` skill treats every machine row as `proposed`. Only `confirmed` rows draw figures, so the floor view draws outlines only, and it says that the layout needs confirming.